**`incomplete_text` items**

An `incomplete_text` item holds text that was still being written when a Resumable Messages turn paused. It appears in the response's `incomplete_content` field, apart from the complete blocks in `content`:

```json
"incomplete_content": [{ "type": "incomplete_text", "text": "An ind", "citations": null }]
```

In this Claude API beta feature, `incomplete_content` exists for information only. Its items never go into `messages` on the resuming request, because the API replays incomplete blocks when the turn resumes.